The `low` setting of effort, the parameter that controls token spending, works best on short, scoped tasks with Claude Opus 4.7. For a task with multiple sections, pair it with an explicit checklist. If latency forces effort to stay low, add targeted guidance to the prompt, as in this Python Messages API call:

```python
client = anthropic.Anthropic()

response = client.messages.create(
    model="claude-opus-4-7",
    max_tokens=4096,
    messages=[
        {
            "role": "user",
            "content": "This task involves multistep reasoning. Think carefully before responding. Find the cheapest shipping plan for these orders.",
        }
    ],
    output_config={"effort": "low"},
)
```